How little can an adapter write for one version in a hillclimb eval? A single identifying string is enough. An adapter, the component that reads a run directory and emits the hillclimb/v2 `state.json`, may skip `paired`, `metrics`, `errors`, `suspicious`, `model`, `diffs`, `change_rationale`, `target`, `description` and `label`, since all of them are optional. What it cannot skip is `id`, the required field of the `Variant` object, holding something like `"v1"` or `"baseline"`.

```json
{
  "variants": [
    { "id": "baseline" },
    { "id": "v1", "label": "Shorter prompt" }
  ]
}
```